Switching tabs from "Open" to "Declined" breaks a review page at a marine-parts exporter, but only after someone has clicked "Load more". The log shows a 400 with "cursor does not match current query parameters".

The page lists members' asks for a higher Claude limit through `GET /v1/organizations/spend_limit_increase_requests`, part of the Spend Limits API for Claude Enterprise organizations. Its `next_page` cursor, sent back as `page` to get more rows, is bound to the filters that issued it. The tab switch changed `status[]` while the old cursor was still being sent. The same error appears when `user_ids[]`, `period[]` or `actor_ids[]` changes under an old cursor, and the rule covers `GET /v1/organizations/spend_limits/effective` as well. The fix is to keep query parameters fixed within a sequence, and to discard the stored cursor and start from the first page whenever a filter changes.